Example requests that delete a telemetry destination through the Claude API carry the value `2026-10-21` in a header, though that header is not required on this endpoint. It is a string, marked optional for Delete a Telemetry Destination (`DELETE /v1/organizations/telemetry_destinations/{destination_id}`), and its name is `anthropic-version`. In a request it appears as `anthropic-version: 2026-10-21`.